**Ops question: what should the host look like for a Claude browser use tool deployment?**

Give it a dedicated container or virtual machine. With `browser_toolset_20260801`, your application operates the browser, and the executor (your code that carries out Claude's calls) belongs in that isolated environment together with it. Four properties matter:

- Privileges are kept to the minimum.
- The browser profile is fresh and has no credentials in it.
- Sensitive filesystems are out of reach.
- Internal networks are out of reach.

Apply the same treatment to every other tool you run next to the browser. Web pages can contain text written to manipulate Claude, so a companion tool with broad access would expose what the browser's isolation was meant to protect.